Seven days is the default window for a deal flow digest, although a user can name another period such as "last 2 weeks" or "this month". Whichever period applies is converted into an exact `start_date` and `end_date`. Coverage depends on who is asking: returning users get the watchlist found in conversation history, and new users must give at least one sector and may add specific companies. These choices make up the first workflow step of funding-digest, a skill in the S&P Global plugin.